**Q: I assumed Automations.app's Cafe24 plugin for Claude only looks at marketing things like coupons and pop-ups. Is that right?**

No, the scope it claims is wider. The Claude marketplace listing for "카페24 매출·전환율 개선 스킬 - Automations.app", a set of 10 Korean-language skills for improving sales and conversion at Cafe24 (카페24) malls, does name coupons, pop-ups and application forms, and email among the things that the skills check. It also names store operations: product options and inventory, order forms and shipping, and Naver Pay (네이버페이). Two more areas complete the list, overseas malls and conversion measurement. This is the listing's own description of what the Automations.app skills check.